`events/poll` in the MCP Inspector CLI sends a single request and is not a poll loop. Looping is left to the calling script, which takes the `cursor` from each result and passes it to the next run as `--cursor`. When `--cursor` is omitted, the poll starts from now and returns nothing that happened earlier. The method needs the Events extension, available on protocol 2026-07-28 and later.

```bash
mcp-inspector --cli https://example.com/mcp --protocol-era modern \
  --method events/poll --event-name deploy.completed --cursor "$CURSOR"
```